Twenty million tickets a year was the volume that four or five customers were going to run through the agents, according to Abhinay Kathuria, Zendesk's Director of AI/ML. He was describing expected use, ahead of a general availability release that Zendesk planned for its AI Summit in November. The product in question was Zendesk's custom agents, which customers build themselves and which run on Claude.